While watching a long refactor in Claude Code, Amara types `/btw` with a question, and an overlay starts showing the answer. She remembers that a different task is waiting on her and presses the left arrow to leave, but the key does nothing.

Amara is attached to a background session, meaning she entered its full conversation from agent view, the research-preview screen opened with `claude agents`. Before Claude Code v2.1.257, `←` didn't detach from such a session while the `/btw` overlay was open. Version 2.1.257 made `←` detach in that state, even in the middle of an answer, and made the overlay reopen on the next attach. On that release or later she can press `←`, deal with the waiting task, then attach to the refactor's row again and find the overlay showing once more.